When the question is how acquisition and conversion changed in GA4 from one comparable period to another, and which meaningful drivers are involved, the HireOtto Marketing Skills plugin for Claude has a skill for it. That skill reviews GA4 website and marketing performance using native batch reporting, and it is named ga4-performance-review.